During a code review, Tomás notices that a colleague's Windows app enters the video session first and only afterwards attaches the object that receives event notifications. He suspects the order is backwards and checks the Zoom plugin's samples reference for the Zoom Video SDK on Windows. That object is called a delegate: a class whose callback methods, such as `onSessionJoin()`, handle SDK events. The reference's rule for delegates is "Always register before joining", and it shows the two calls in this order:

```cpp
sdk->addListener(new MyDelegate());
sdk->joinSession(context);
```

Registration happens through `addListener`, and only then does `joinSession` run with the session context. Tomás asks his colleague to swap the two lines so that the app follows the pattern used across Zoom's samples.